A team that wants to host Claude Managed Agents itself, for example on its own Kubernetes cluster, needs access first. The way to ask for self-hosted Claude Managed Agents is to get in touch with the Anthropic account team. Where a Claude Console organization has been granted access already, its members sign in to the Claude Console and switch over to that organization.